To find out what triggers a review requirement at a company that builds product AI, Anthropic's AI governance counsel plugin describes a feature that makes automated decisions with no human review in the loop. It pairs that example with two others: content recommendations personalized from user behavior, and AI lead scoring used to prioritize sales outreach. Together the three form the builder set of scenario prompts in the cold-start-interview skill of ai-governance-legal, a plugin in the claude-for-legal GitHub repository.